Two stored objects sit in the namespace for a drone survey firm's flight-log tools, and a ticket says to remove "the tunnel secret." Which one it means matters for a Claude Enterprise MCP tunnel on Helm.

`tunnel-setup` contains the setup token. Delete it once setup passes.

`mcp-tunnel` stays, on Helm and on Argo CD alike. It can hold a certificate authority (CA) that is already on the tunnel, and setup keeps such a CA. For an install with another name, read that name in place of `mcp-tunnel`.

Docker Compose has an equivalent rule: preserve the `data/` directory, since it can hold that CA too. On a research preview tunnel, these repair instructions hold for release 3.0.0 or later.